**Who writes, runs and steers a dynamic workflow?**

Three parties share the work when Claude Managed Agents spreads a task over many agents. The agent authors the program, which organizes the agents into phases and merges their results. The server executes the program in the background. The developer states in the system prompt when the agent should begin, then watches the session's event stream. The program is called a workflow, its execution is a workflow run, and the events to watch are `workflow_run.*`. Dynamic workflows were released in beta on October 9, 2026.